List Plugin Installation Settings, the Plugins API endpoint `GET /v1/organizations/plugins/{plugin_id}/installation_settings` for Claude Enterprise organizations, is rate limited to 300 requests per minute. The limit applies to the organization the key was created in. If the key has no organization of its own, it applies to the parent organization. The allowance is not reserved for this endpoint: all Plugins API `GET` requests and validation requests share it.